Yuki is writing a Claude Code plugin for her design team and keeps it in a folder on her laptop. Assuming Claude Code runs from a stored duplicate, she searches `~/.claude/plugins` for a copy to patch after each change.

Her setup doesn't load from such a copy. `~/.claude/plugins` is where Claude Code keeps cloned marketplaces and installed plugin versions, but one case loads in place. When a plugin is listed by relative path in a marketplace that was added from a local path, Claude Code loads it from its source directory rather than from a cache copy.

Both conditions have to hold: Yuki added the marketplace from a local path, and the marketplace lists her plugin by relative path. With that arrangement, the folder she edits is the one Claude Code loads from.